**Telling from the path whether a workspace ID is needed**

The workspace ID (a value starting `wrkspc_`) is normally required on Claude Models on Google Cloud (Anthropic managed) unless a base URL is set, yet some requests work without it. The request path shows which ones. If it begins with `/v1/organizations/`, the route is organization-level and the ID isn't needed. The same holds for user profile routes, found at `/v1/user_profiles`. Those are the two exempt kinds of route.